**Q: For our Claude app's eval, could I export a sample of live user requests today, commit it, and sort out the data handling review later in the sprint?**

Reverse that order. When eval inputs come from production traffic, the questions about data retention and PII (personally identifiable information) are not optional, and they have to be resolved before you pull the data. Raising them after the file has been committed is too late, because the data has already been copied and sits in the repository. Ask the retention and PII questions first, get them answered, and only then export the sample that will become the eval's input set.